Fuel-card totals from a delivery fleet's chat tool keep disagreeing with the accountant's. The tool pastes the whole monthly CSV export into the message to Claude Sonnet 5 and asks for sums by depot.

Anthropic measured this arrangement on August 19, 2026. With a 1,862-row liquor-sales CSV placed directly in context, Claude Sonnet 5 got 6, 7, and 7 of 25 aggregate questions right across three runs, about 7 on average. Grading required an exact match with answers computed by pandas.

The conditions matter when reading that score. Thinking was disabled, because the in-context setup cannot complete at the default; output was capped at 4,000 tokens; and prompt caching was not used.

The alternative that Anthropic compared keeps the rows out of the prompt: upload the CSV through the Files API and use the `code_execution_20260120` tool.